A university admissions communicator has just received her monthly marketing report from Claude and still has a presentation and an update to her dean ahead of her. The performance-report skill in Anthropic's Marketing plugin tells Claude to close by offering four follow-ups, asking:

"Would you like me to:
- Create a slide-ready summary of these results?
- Draft a stakeholder email with the key takeaways?
- Dive deeper into any specific metric or channel?
- Set up a reporting template you can reuse next period?"

The offer comes after the report is delivered and is phrased as a question, so the choice is hers. The slide-ready summary fits her presentation, the stakeholder email fits the note to the dean, and the reusable template would serve next month's report.